**Setting spend limits on five workspaces in Claude Platform on AWS. Does each one need its own notification address?**

One address can cover all five. Every spend limit needs at least one email recipient, added before you set the limit, but an address in **Email recipients** under **Organization limit** satisfies both organization limits and workspace limits.

If you'd rather keep things per workspace, a recipient entered under **Workspace limits** is enough for that workspace's limit. Both lists are on the Claude Console page `platform.claude.com/spending/spend-limits`, where the Admin role sets limits.

You have to enter actual email addresses. Role-based recipients, such as all admins, aren't available on Claude Platform on AWS.